Whether a built-in tool only looks at files or can alter things determines its recommended policy on Claude Managed Agents (beta). Tools that run commands or change files (`bash`, `write`, `edit`) should have the server evaluate each call with `auto`, moving to `always_ask` when their changes outside the sandbox are irreversible. An application that passes end-user text to the agent should also put `bash` on `always_ask`. The three tools that read sandbox files without changing anything, `read`, `glob` and `grep`, can run under `always_allow`.